An OpenTelemetry destination's settings are outside customer-managed encryption key (CMEK) coverage on Claude Platform. Anthropic's key encrypts them, including the name, the endpoint URLs, and the request headers. Request header values have an additional property: they're write-only, which means API responses never return them.